**Getting further pages of spend limit increase requests**

An organization can have more spend limit increase requests than one response from the Claude API holds. Moving forward through them relies on a cursor rather than a page number: the caller takes an opaque string from one response and submits it with the following call. On the beta organization endpoint `GET /v1/organizations/spend_limit_increase_requests`, the cursor arrives in `next_page`, which may also be null, and is sent in the optional string query parameter `page`.